**The example research agent in action**

The research agent in Anthropic's "Skills explained" guide (March 5, 2026) is activated with a request: "Analyze how our top three competitors are positioning their new AI features and identify gaps we can exploit". The guide describes five things happening. Project context loads the uploaded research and project instructions. MCP (Model Context Protocol) connections search Google Drive and pull GitHub data. The competitive-analysis Skill supplies the analytical framework. In Claude Code, the market-researcher and technical-analyst subagents gather industry data and review technical implementations. Finally, the user refines the work with a prompt such as "Focus especially on enterprise customers in healthcare".